**Q: Does Anthropic have a skill for making my slides and docs look consistent? I keep picking colors by hand.**

Yes, the theme-factory skill does this. It is in Anthropic's GitHub repository anthropics/skills, at `skills/theme-factory/SKILL.md`. A skill is a folder of instructions, scripts and resources that Claude loads dynamically for a specialized task, and this one is a toolkit for styling artifacts with a theme. The artifacts can be slides, docs, reports, HTML landing pages and the like. It comes with 10 pre-set themes, each a set of colors and fonts, that can be applied to any artifact. The skill can also generate a new theme on the fly.